**Prefill (Claude API)**

Prefill is the technique of making the final entry in `messages` an `assistant` message. The response content then continues immediately from the text of that message, which constrains part of the model's response. Support depends on the model: on models that don't support prefill, creating a message that ends with a partial `assistant` response returns a 400 error. For a model that supports it, a prefilled request looks like this:

```json
[
  {"role": "user", "content": "What's the Greek name for Sun? (A) Sol (B) Helios (C) Sun"},
  {"role": "assistant", "content": "The best answer is ("}
]
```